`triaging-test-failures` is a component of Quality Supervisor, the Claude marketplace plugin for Qase, and it triages the failures in a Qase test run. According to the listing, it clusters failures by error signature and separates real product bugs from automation, environment and flaky noise. It also files defects as part of the triage.